Pydantic is one example of a library with partial JSON parsing, and such a library can parse the tool input that a Claude Messages API stream sends as partial JSON strings in `input_json_delta` deltas. The alternative is the streaming helpers of an Anthropic SDK. In the Python and TypeScript SDKs, the helpers go further and give access to the parsed `input` of a `tool_use` block incrementally, as it streams.